A chat in a Cowork project can read the files in the project's folders when the organization deploys Claude Desktop with its own model provider. Selecting a file that Claude read opens it beside the chat. If the organization has also turned on the project coordinator, the project's own chat gains more: Claude can search the web, open web pages and use the organization's connectors there, under the same settings that apply in a task.